**Getting a refresh token for a customer who is already linked**

*We launched Linked billing without refresh tokens, and customers' access tokens expire within 1 hour. How do I fix that for people who already linked?*

A refresh token gets new access tokens without asking the customer again. In the Linked billing beta on the Claude API, adding one for an existing customer takes three steps:

1. In the Claude Console, open the app's **Permissions** tab and turn on **Offline access**.
2. Have the customer approve again: repeat the original approval with their existing user profile, without unlinking, and ask for these scopes:

```
billing:attribution offline_access
```

3. The code exchange, where your back end trades the one-time code for a connection, returns a new connection ID. Store it in place of the old one.